**Web and native Claude buttons compared**

An application can present the Claude sign-in or Linked billing button in HTML, or build it without HTML, as mobile and desktop apps do. Both kinds serve Claude Platform OAuth, a Beta Service that can change during the beta and might not be suitable for production use.

**Where the logo comes from.** On the web, the `<a class="claude-button">` element contains the logo, and it goes wherever the button should appear. As a result, a page's Content Security Policy needs no Anthropic host to show the button. A native button uses the file `claude-logo.svg`, an SVG with one path, `viewBox="0 0 24 24"`, a width and a height of 24, and the fill `#D97757`.

**What the two share.** The native button takes the colors and sizes of the web button. These sizes hold at the default 14-pixel font size on a page with a 16-pixel root font size:

| Part | Size |
| --- | --- |
| Height | 40 pixels |
| Padding above and below | 8 pixels |
| Padding at the sides | 12 pixels |
| Corner radius | 8 pixels |
| Logo | 20 by 20 pixels |
| Logo-to-words gap | 10 pixels |

The file declares 24 by 24, but a default-size button shows the logo at 20 by 20. The logo precedes the words and keeps `#D97757` on light and dark buttons. When a native button is resized, everything scales except the border and the focus outline.

**Screen readers.** Both kinds hide the logo, because the words name the button. The web markup does so with `aria-hidden="true"` on the `<svg>`.